Where can rubric-graded agent work run, and what happens to its data? Three platforms offer it, each in beta: the Claude API, Claude Platform on AWS, and Claude Models on Google Cloud (Anthropic managed). Transcripts remain until you delete them, because sessions are stateful resources. Zero data retention (ZDR) eligibility does not apply, with one exception for self-hosted Managed Agents under Legacy ZDR. These conditions describe outcomes in Claude Managed Agents, whose beta header is `managed-agents-2026-04-01`.